No output tokens billed, but a normal cache-write charge on `cache_creation_input_tokens`: that is the cost profile of filling the Claude prompt cache ahead of real traffic. The call returns right away with a populated `usage` block and nothing to read, since it carries `content: []` and `stop_reason: "max_tokens"`. These values are the expected result of a pre-warm request, which is a Claude API request with `max_tokens: 0`.